# How to hold a conversation with the Python message thread helper

Message threads, in beta on the Claude Messages API, let each request after the first carry only the new messages. The Python SDK wraps the feature in a helper, which needs `anthropic` 2.2.0 or later.

```python
import anthropic

client = anthropic.Anthropic()

thread = client.beta.messages.thread(
    model="claude-opus-5-6",
    max_tokens=16000,
    cache_control={"type": "ephemeral"},
    system="You are a support agent for Acme. Keep replies short.",
    unsupported_request_behavior="continue_unthreaded",
)

thread.send({"role": "user", "content": "Hi! I have a question about an order."})
reply = thread.send({"role": "user", "content": "How long does standard shipping take?"})

for block in reply.content:
    if block.type == "text":
        print(block.text)
```

1. **Build the helper.** Calling `client.beta.messages.thread(...)` makes no API request.
2. **Send the first turn.** The first `thread.send(...)` is what creates the thread on the server.
3. **Send further turns.** Each later `thread.send(...)` continues the thread. The reply is an ordinary message, so its `content` blocks are read in the usual way.

Two arguments deserve a closer look. The top-level `cache_control={"type": "ephemeral"}` is optional and caches each turn. A thread does no caching unless you ask for it. With `unsupported_request_behavior="continue_unthreaded"`, the helper falls back to requests without `thread` when the API refuses threads, as it may for an organization with HIPAA readiness enabled.

The helper holds the full conversation in memory and nowhere else. If the chat has to resume after the Python process restarts, save the messages in your own storage as you go.